One overall satisfaction score looks healthy for a hiking-trail app whose route briefings come from Claude Sonnet 5.6 in English, German, Chinese (Simplified) and Indonesian. Most users read English, though, so the average says little about the other three languages.

The fix is to measure output quality in each supported language. The developer defines success criteria for a briefing, builds evaluations for them, and runs those evaluations language by language. General evaluation methods apply to this multilingual work.

Separate measurement matters because performance varies by language. On the Global-MMLU benchmark, zero-shot with adaptive thinking at the `max` effort level, Claude Sonnet 5.6 scores 98.8% of its English result in German, 98.9% in Simplified Chinese and 98.6% in Indonesian. Those differences fall within measurement noise, and they describe benchmark questions, so route briefings still need their own tests.